Some business rules found in a legacy codebase need a human decision before a modernization plan or build can rely on them. In the code-modernization plugin for Claude Code (GitHub repository anthropics/claude-plugins-official), those rules live in `analysis/$system/BUSINESS_RULES.md`, with `$system` standing for the system's name. A person confirms or corrects the ones that rest on judgement, and the answers are saved for the plan and the build to honor. The command that runs this step is `modernize-review`, and it accepts `<system> [flagged|p0|all]`: a system name followed by an optional scope.